Marisa, a release engineer, wrote a small script that checks what Claude Code is about to do on her team's build machine. One afternoon the script hung until it timed out, and the action went ahead unchecked. She wants a broken check to stop the action.

Her script runs as a Claude Code hook, and the option she needs is `onFailure`. Claude Code 2.1.295 (October 8, 2026) added it for command hooks and HTTP hooks. She sets this on the hook:

```
onFailure: "block"
```

With that value, three kinds of failure block the action instead of letting it through: the hook can't start, the hook times out, or the hook exits with an unexpected code. Marisa runs `claude --version` on the build machine to confirm that it has 2.1.295 or later.